**A teammate says we can cache the browser use toolset piece by piece, by marking individual members under `configs`. True?**

No, the Claude API doesn't accept `cache_control` inside a member's `configs` entry. The members of the browser use toolset load as one definition, so a prompt caching breakpoint can't fall between them. The computer use toolset works the same way.

For either toolset, add `"cache_control": {"type": "ephemeral"}` to the toolset entry in your `tools` array. The breakpoint, meaning the point where the cached prefix ends, then lands right after the toolset's definition. It's the same rule that applies to `mcp_toolset`: mark the toolset entry, not one of the things it contains.